Elena is a librarian at a technical college, and she keeps a short reference sheet of the add-ons her colleagues use with Claude. A lecturer has asked her to include one for finding learning material, and she wants to write down exactly what actions it offers.

For the O'Reilly plugin in the Claude marketplace, the answer is in the part of its listing headed "Tools." That part names the tools the plugin provides, and it shows a single entry:

```
search_oreilly_content
```

Elena records that name on her sheet as the only tool listed. It matches what the listing says the plugin is for: connecting Claude to O'Reilly's catalog of technical and professional skills development resources, so that someone can say what they are looking for and get recommendations for books, video courses, upcoming live events, curated learning plans, and more.